**First time shipping a moderation feature here! The Claude API returns a verdict, I hide the comment, and then I throw the result away. Am I missing something?**

You are discarding information that helps you improve the system. A production best practice for Claude-based content moderation is to analyze the moderated content: keep track of which types of content get flagged, then look for trends and for areas that need work. If your prompt asks Claude for a JSON verdict with a `categories` field listing the violated categories, as Anthropic's examples do, you already have the labels to tally. Counting them over time shows, for instance, whether one category such as Conspiracy Theories or Specialized Advice accounts for a growing share of flags.